The `JSON` field on response structs in the Anthropic Go SDK (`github.com/anthropics/anthropic-sdk-go/v2`) holds metadata about each property of the response, with one `respjson.Field` value per property. The data fields beside it are all ordinary value types such as `string` and `int`, never pointers or wrappers. This illustrative struct shows the layout:

```go
type Animal struct {
	Name   string `json:"name" api:"nullable"`
	Owners int    `json:"owners"`
	Age    int    `json:"age"`
	JSON   struct {
		Name        respjson.Field
		Owners      respjson.Field
		Age         respjson.Field
		ExtraFields map[string]respjson.Field
	} `json:"-"`
}
```